**Q: For true/false and number settings in a plugin's frontmatter, I believe the plugin-settings parsing recipes skip the quote-removal step used for strings. Correct?**

Correct. In its parsing techniques, the plugin-settings skill from Anthropic's plugin-dev toolkit for Claude Code reads boolean and numeric fields with just a `grep` for the field name and one `sed` that removes the name. `FRONTMATTER` holds the YAML already extracted from the `.claude/plugin-name.local.md` file.

```bash
ENABLED=$(echo "$FRONTMATTER" | grep '^enabled:' | sed 's/enabled: *//')
# Compare: if [[ "$ENABLED" == "true" ]]; then

MAX=$(echo "$FRONTMATTER" | grep '^max_value:' | sed 's/max_value: *//')
# Use: if [[ $MAX -gt 100 ]]; then
```

The two types differ in how the value is tested afterwards. A boolean is compared as a string against `"true"`, while a number is compared numerically, here with `-gt 100`.